**I want Claude Code to know my sandbox URL for this one project, but I don't want it committed to the team's CLAUDE.md. Options?**

Create `./CLAUDE.local.md`. This file holds Claude Code's local instructions, meaning personal preferences specific to one project, such as your sandbox URLs or your preferred test data. It applies only to you and only in the current project, whereas the project's `./CLAUDE.md` is shared with team members via source control. You should add the local file to `.gitignore`:

```
CLAUDE.local.md
```

Local instructions are the most specific scope, so Claude Code loads them last, after managed policy, user and project instructions.